**Annotated trace: three requests through `GET /v1/sessions`**

The beta Sessions API of Claude Managed Agents pages its list with cursors: opaque values that one response hands to the next request. The trace below omits headers, and angle brackets stand for values copied from a response.

```
GET /v1/sessions?limit=20
```

The response holds up to 20 sessions in its `data` array, because `limit` caps the items per page. On this first page `prev_page` is `null`. If more sessions exist, `next_page` holds a cursor.

```
GET /v1/sessions?limit=20&page=<next_page from response 1>
```

The cursor travels in the `page` query parameter. Repeating this step walks forward, and a `next_page` of `null` marks the end of the results.

```
GET /v1/sessions?limit=20&page=<prev_page from response 2>
```

Stepping back uses the same `page` parameter with the `prev_page` value. A program that uses a Claude SDK has to do this step itself, since SDK auto-pagination only moves forward.

Three cautions apply when reusing the pattern on other Claude API list endpoints:

1. No endpoint other than `GET /v1/sessions` returns `prev_page`.
2. On endpoints that support sorting, `order` takes `asc` or `desc`, and a `page` cursor works only with the `order` it was created under. Changing direction means starting again without the old cursor.
3. The Models API, the Message Batches API and several Admin API endpoints use another scheme. Their query parameters are `after_id` and `before_id`, and their responses carry `has_more`, `first_id` and `last_id`. The reference page for each endpoint lists its exact fields.